**Who controls Claude Tag routines, and whose access do they use?**

*A teammate set up a scheduled task with Claude in our Slack channel. I assume it runs with her permissions and only she or an admin can turn it off. Right?*

Both assumptions are wrong. In Claude Tag, a routine (a scheduled or run-once task that Claude runs on its own) runs with the channel's access, not with the access of the person who created it. Control is also open to the channel: anyone in it can ask Claude to set up a routine, list what's scheduled, or disable one. You can ask Claude in that channel to list the scheduled routines and then ask it to disable your teammate's.